Getting Claude to work as though it was built for a given team depends, in Anthropic's account, on customizing a plugin with the company's tools, terminology and processes. Uncustomized, the plugin is still described as a strong starting point for the role. What gets customized is a package of skills, connectors, slash commands and sub-agents aimed at a single job function, which is how each plugin in the GitHub repository anthropics/knowledge-work-plugins is put together.